Checking an agent's versions from a terminal takes an agent ID in `$AGENT_ID`, an API key in `$ANTHROPIC_API_KEY` and one curl command against the Claude API. The key travels in the `Authorization` header after the word `Bearer`.

```bash
curl https://api.anthropic.com/v1/agents/$AGENT_ID/versions \
    -H 'anthropic-version: 2026-10-21' \
    -H 'anthropic-beta: managed-agents-2026-04-01' \
    -H "Authorization: Bearer $ANTHROPIC_API_KEY"
```

This `GET` request calls the beta Managed Agents endpoint named List Agent Versions.